Six sample trail reports, three fine and three abusive, sit in a list on a hiking app developer's laptop. He wants to run them through Claude and scan readable results in the terminal.

Anthropic's Python moderation examples include a loop for this. `moderate_message` sends one comment and the unsafe categories to Claude and returns a Boolean verdict, the violated categories and an explanation.

```python
for comment in user_comments:
    print(f"\nComment: {comment}")
    violation, violated_categories, explanation = moderate_message(
        comment, unsafe_categories
    )

    if violation:
        print(f"Violated Categories: {', '.join(violated_categories)}")
        print(f"Explanation: {explanation}")
    else:
        print("No issues detected.")
```

Flagged reports show their categories and reason, and clean ones show "No issues detected." The loop for the graded function, `assess_risk_level`, has no such message. It always prints the level and prints the rest only when present:

```python
    print(f"Risk Level: {risk_level}")
    if violated_categories:
        print(f"Violated Categories: {', '.join(violated_categories)}")
    if explanation:
        print(f"Explanation: {explanation}")
```